`-replace=terraform_data.first_external_id` is the option for deliberately changing the ids of a customer-held Enterprise Frontier Safeguards (EFS) bucket set up on Amazon S3 with Terraform. Add it to the apply command along with the new `-var` values. The resource it names creates nothing in AWS; it remembers the external ID from the first apply, built from `organization_id` and any `user_profile_id`. Without the option, an apply with different ids stops with nothing changed. Forcing the change replaces the IAM roles, so if "Test setup" has already passed in the Claude Console, Anthropic loses its ability to reach the bucket.